The Tunnels API of the Claude API is in research preview, and that status has two practical consequences. First, every request to it has to carry the beta header `anthropic-beta: mcp-tunnels-2026-06-22`; this includes calls to Create Tunnel Certificate, the endpoint that registers a CA certificate on a tunnel. Second, the API may change without a deprecation period.

```
anthropic-beta: mcp-tunnels-2026-06-22
```